Someone searching the FedRAMP Marketplace for Anthropic's FedRAMP High product should look under Palantir's name, at the entry called Palantir Federal Cloud Service – Supporting Services. The authorization appears there because the product runs on FedStart, which is Palantir's platform. The Anthropic product covered by that listing is Claude for Government.